The `-s, --scope <scope>` flag on the Claude Code commands `claude plugin enable` and `claude plugin disable` names the settings file that the command writes to. It accepts `user`, `project`, or `local`:

```bash
claude plugin enable formatter --scope project
```

The flag is optional. When it is left off, the scope is auto-detected: the command looks through the settings files in the order local, project, user and acts on the first scope that mentions the plugin.